Shortly before a client demo, a contractor building an online auction app in Flutter wants a quick way to check his Zoom video feature. He also has to get a new colleague's machine ready to build the project from scratch.

Two documents in the zoom-video-sdk-flutter skill fit these jobs. The skill is part of the Zoom plugin in anthropics/knowledge-work-plugins and covers Flutter apps built on the Zoom Video SDK. For the pre-demo check there is `RUNBOOK.md`, listed under Operations as a "5-minute preflight and debugging checklist". For the colleague there is the Setup Guide at `examples/setup-guide.md`, which covers package setup and platform prerequisites. The Setup Guide is also the fourth item in the skill's Start Here list.